**Avoiding double-counting across a date range**

Adding up daily distinct counts would count a user twice if that user was active on two days. The Claude API's plugin analytics avoid summing in such cases, while addable counters are simply totaled across days. A distinct-count field instead gets one of four range values: an exact recomputation over the window, an approximation (typical error below 2%), null, or an exact per-day sum for creation-event counts whose daily values cannot overlap. These rules govern the range-rollup mode of `GET /v1/organizations/analytics/plugins`, which `starting_date` turns on.